**I get that a dream takes inputs, but what does Claude do with each one?**

A dream in Claude Managed Agents (research preview on the Claude API) is a memory curation job with two kinds of input, and each has its own role.

The `memory_store` input names a pre-existing memory store through `memory_store_id`. Claude verifies that store, removes duplicates and reorganizes it. The `sessions` input lists past sessions in `session_ids`, anywhere from 1 to 100 of them. Claude mines those transcripts for patterns and insights and folds its findings into the output.

In the Python SDK, the `inputs` list has this shape:

```python
inputs=[
    {"type": "memory_store", "memory_store_id": store_id},
    {"type": "sessions", "session_ids": [session_a, session_b]},
]
```

The result is written to a separate output memory store.